# Pre-review checklist for pull requests to the Anthropic Ruby SDK

The checks below come from conventions that the anthropic-sdk-ruby repository records in its CLAUDE.md.

**Has the fix reached every twin?** A lot of logic in the gem exists twice, once for GA and once for beta, as in `resources/messages.rb` and `resources/beta/messages.rb`. Some entry points form a set of four (`create`, `stream`, `stream_raw`, `count_tokens`), and each platform client derives a base URL and attaches per-attempt auth on its own, with Bedrock and Vertex additionally rewriting requests in `adapt_request`. A streaming-header fix once landed in the generated `stream_raw` and missed the hand-written `stream` next to it. Shared pieces like `Helpers::Messages` and `AWSAuth` are preferred over parallel copies.

**Does the behavior match the other SDKs?** Matching is the default for environment variable and option names, header semantics, credential precedence, the non-streaming `max_tokens`/timeout guard, telemetry values and helper shapes, such as the accumulated stream returning the non-streaming `Message`. Mention any intentional divergence in the pull request.

**Did the lockfile's `sorbet` version change?** If so, run the full `rake typecheck` and repair `rbi/` in the same pull request. Earlier Sorbet upgrades have made previously valid `.rbi` output fail for downstream Tapioca users.

**Did a codegen sync conflict in `lib/anthropic.rb`?** Every hand-written `require_relative` should survive, the generated side should be accepted as it is with both removals and additions, and this command should still load the gem:

```
bundle exec ruby -e 'require "./lib/anthropic"'
```

**Are errors handled by convention?** SDK conditions use existing error types rather than new ones or bare `StandardError`/`RuntimeError`, the original exception is preserved as `cause`, and HTTP-status mapping stays with `APIStatusError.for`.